Marriage, kids and retirement are the life milestones that one Claude marketplace listing cites when it describes helping people prepare financially. The same listing says its users can know whether they are on track to remain financially healthy. Both planning claims come from the page for Moneytree, the plugin that brings a user's finances into Claude to be explored by asking.